Instructions for the agent, answers to paused tool calls and outputs of custom tools look like three different operations, yet a C# client of Claude Managed Agents (beta) sends them all the same way. Each is built as its own params object, treated as a `BetaManagedAgentsEventParams` from the `Anthropic.Models.Beta.Sessions.Events` namespace, and posted with `events.Send(session.ID, new() { Events = [e] })`. A one-line helper therefore serves the whole loop.

```csharp
Task Send(BetaManagedAgentsEventParams e) =>
    client.Beta.Sessions.Events.Send(session.ID, new() { Events = [e] });

await Send(new BetaManagedAgentsUserMessageEventParams
    { Content = [new BetaManagedAgentsTextBlock { Text = "List the files" }] });
await Send(new BetaManagedAgentsUserToolConfirmationEventParams { ToolUseID = id, Result = "deny" });
```